Conditional destinations of a self-hosted Claude Managed Agents server depend on your setup and come on top of its inference provider and database. They include a service issuing the model-call credential, if the server obtains it from one; a cloud provider's model-listing service, when models are listed separately; an OpenTelemetry collector; single sign-on identity providers; a secret manager or key management service plus the issuers of its credential; and any other service you configure. To check traffic, record the hosts you use for the server's destinations and search your egress proxy or firewall log for others.